**I have two versions of a poster and want Claude to spot the changes. Should I describe each in its own call and diff the answers?**

Send both in one `user` message, where they are analyzed jointly. This suits comparisons, differences and sequences such as document pages. Put a short label before each `image` block so that you can cite it by name, now and in later turns, and end with the question. With the Python SDK and Claude Opus 5.6:

```python
client = anthropic.Anthropic()
message = client.messages.create(
    model="claude-opus-5-6",
    max_tokens=1024,
    messages=[{
        "role": "user",
        "content": [
            {"type": "text", "text": "Image 1:"},
            {"type": "image", "source": {"type": "base64", "media_type": "image/png", "data": old_poster}},
            {"type": "text", "text": "Image 2:"},
            {"type": "image", "source": {"type": "base64", "media_type": "image/png", "data": new_poster}},
            {"type": "text", "text": "What changed from Image 1 to Image 2?"},
        ],
    }],
)
```